# Glossary: labels that end or replace something on an MCP tunnel

An MCP tunnel routes traffic from Claude Platform to MCP servers running in a private network. The feature is a research preview, available after requesting access. Several labels in the Claude Console sound similar but act on different things.

**Archive.** A command in a tunnel's row menu on the MCP tunnels page. It retires the whole tunnel. The effect is immediate, so no further connections are accepted, and there is no undo.

**Archived.** A filter on the tunnel list that shows tunnels that have been retired. A row shown here is a record of a tunnel that no longer accepts connections and cannot be returned to service.

**All.** The other filter under which archived tunnels stay visible.

**Rotate token.** A control in the **Connection** section of the tunnel's detail page. The tunnel token is the secret that the tunnel stack, the software running inside the network, dials in with. Rotation invalidates the current token and issues a new one. Established cloudflared connections are not severed, so the stack can be redeployed with the new value while old connections drain. This control is the one to use when only the token must change.

**Add certificate.** Registers a CA certificate, which Anthropic uses to verify the inner TLS connection to the proxy. Up to two certificates can be active on one tunnel.

**Revoke.** Appears on a certificate's row and retires only that certificate. For a swap without downtime, it comes last: add the new certificate next to the old one, redeploy the proxy with the new key pair, confirm that traffic flows, then revoke the old one. The tunnel stays in service throughout, which would not be true after **Archive**.